**Identifying the skill when fetching one of its versions**

A value such as `skill_01JAbcdefghijklmnopqrstuvw` uniquely identifies a skill in the Claude API. Code should not rely on that exact pattern or character count, since skill IDs may take a different format or length in the future. To retrieve a version through the beta Skills API's Get Skill Version endpoint, `GET /v1/skills/{skill_id}/versions/{version}`, the caller places this string in the URL as the path parameter called `skill_id`.